**Finding evidence for a table-building agent**

A developer making a camera comparison site uses the Claude API to search the web and fill a large grid of products. Two things go wrong: rows are missing, and some cells are incorrect. She wants measured results from work shaped like hers.

Among the benchmarks in Anthropic's cost and intelligence guide for Claude Platform, WideSearch (Wong et al., 2025) fits. It consists of broad web-research tasks graded on a many-row table's completeness and accuracy, the two qualities she cares about. Anthropic ran 200 problems with 3 runs per configuration on August 1 to 2, 2026.

With Claude Fable 5 on WideSearch, `medium` effort, a per-request level trading cost for intelligence, matched the default's accuracy at lower cost. She can treat that as a starting point and grade her own camera tables for missing rows and wrong values.